Wen is bringing up the self-hosted Agent Proxy for her company's Claude Code sessions and hits two 403s in one afternoon. The first says something is "not enabled for this organization". The second appears inside a test session as `Proxy refused to open a tunnel: 403`.

For the first, she contacts her Anthropic account team about the organization that the key belongs to. For the second, one cause is that Anthropic refuses the proxy for her organization, so she runs the proxy's diagnostic command and reads its `API:` line:

```
claude self-hosted-agent-proxy doctor
```

If that line passes, the next step is the Anthropic account team. If it fails, its message names the fix, such as replacing a wrong, expired, or revoked Agent Proxy key and restarting the proxy.